Checking unsupervised Claude Code runs and working with plugins are the last two lesson topics in the Claude Academy course "Claude Code in action". The lessons are titled "Trust it: Verifying unsupervised runs" and "Plugins". A learner scanning the course outline will find the two of them, and no others, under the heading "Verify and share".